**Generative AI: definition**

Generative AI is a type of AI that creates new content. Text, images and code are all examples of what it can produce. Claude Academy's AI Fluency for K-12 Educators course uses this point to separate generative AI from other AI types: it does more than retrieve data that already exists or analyze it. The definition is one of the key takeaways of the course's lesson "AI capabilities and limitations."